**What the employment-legal setup interview builds**

The `employment-legal` plugin in Anthropic's `anthropics/claude-for-legal` GitHub repository supports in-house employment law work. Its first-run setup is a skill named `cold-start-interview`, a set of instructions Claude follows to interview the user and write the plugin's configuration.

Once the user has chosen quick or full setup, the skill has Claude give a short orientation. It describes three things the plugin maintains. The first is a practice profile, which covers the jurisdictional footprint (the states and countries with employees), termination flags and handbook references. The second is a leave register with deadline alerts, and the third is an investigation case file structure. The orientation also says the plugin learns the user's practice, risk calibration and house conventions, and records them in a plain-text file that it reads every time. All answers can be changed afterward.

The profile is built fresh, and its permitted inputs are narrow: the user's typed answers and documents the user explicitly uploads. Claude is told not to read personal Claude history, other conversations, `~/CLAUDE.md`, personal notes or ambient context. When something relevant, such as a company name, is already visible in the conversation, Claude is to ask first: "I think you mentioned X earlier — should I use that?"

For users who object to the time involved, the skill supplies an argument. Every command in the plugin reads the configuration this interview writes, so a generic configuration produces generic output: a default jurisdiction table, a default list of high-risk termination flags, a default escalation matrix, and a review that handles California and Texas identically. Output becomes specific when the plugin has the actual footprint, the actual hiring and termination triggers, and the actual reporting lines.